**Test Plan: A Python Client for Claude Managed Agents Sessions**

These cases cover how a client reacts to the status and `stop_reason` of a Claude Managed Agents session. They share one constant, which lists the settle events, the events that resolve in-progress work without starting anything new.

```python
SETTLE_EVENTS = {
    "user.tool_confirmation",
    "user.tool_result",
    "user.custom_tool_result",
    "user.interrupt",
}
```

**Case 1: repeated turns.** Simulate `idle`, `running`, `idle`, `running`, `idle`. A new event takes the agent from `idle` to `running`, and finishing brings it back, so the client must tolerate this alternation and must not treat the first return to `idle` as the end of the session.

**Case 2: retryable error.** Simulate `rescheduling`. This status follows a retryable error and means that the session is ready for the orchestration system to pick it up. The client should keep tracking it.

**Case 3: unrecoverable error.** Simulate an unrecoverable error ending in `terminated`. The client should stop using the session. Add a variant in which `terminated` follows normal completion, since that status covers both.

**Case 4: waiting on the client, no async tools.** With `stop_reason: requires_action`, assert that every outgoing event type is in `SETTLE_EVENTS`.

**Case 5: waiting on the client, async tools.** With the same stop reason, the session usually accepts a `user.message` as well. Allow the client to send one, and test the path where it is not accepted.

**Case 6: budget pause.** With `budget_reached`, assert that the client sends only members of `SETTLE_EVENTS` and holds back anything that would begin new work.